**What should I tell Claude when the user interrupts while my app is holding a `wait` call?**

With async tools on the Claude Messages API, a slow tool call gets a `tool_result` with `status: "running"`, and Claude calls the wait tool when it has nothing else to do. When a user message arrives, stop holding that wait call and answer it, placing the user's text last in the same message. If a call stays running, Anthropic recommends adding a space and then this text to the end of the wait answer's `content`:

```text
If a message from the user follows that you have not answered and it needs a tool call, make that call now. Otherwise write your reply in a response with no call, even if you can only say that the work is still running. Do not call wait in that response.
```